Several threads in one Claude Managed Agents (beta) session can point to the same subagent. This happens when the primary thread's agent calls multiple copies of a single subagent, for example three copies that work in three threads. When you list the session's threads, those entries share one `agent`, so that value alone doesn't tell them apart.